**`kubectl apply` installs of Claude Enterprise MCP tunnels and setup**

An MCP tunnel install made with `kubectl apply` always uses the option in which you supply the server certificate. With that option, the setup component, which otherwise stores the tunnel domain and ID at its first run, doesn't run when you deploy a corrected domain or ID in Claude Enterprise. The correction consists of checking the certificate against the correct domain, renewing it if a check fails, and applying the change in the cluster.